**How should I word a prompt so Claude turns a question into SQL? Does the question go at the top or after the table description?**

In the Claude Cookbook notebook "How to make SQL queries with Claude", the schema (the description of the table's columns) comes first and the question comes last, with the instructions between them. The Python prompt, which the notebook sends to `claude-opus-5-5`, is an f-string:

```python
prompt = f"""Here is the schema for a database:
{schema}
Given this schema, can you output a SQL query to answer the following question? Only output the SQL query and nothing else. Do not wrap it in a code block.
Question: {query}
"""
```

Here `schema` is the table definition as text and `query` is the natural language question. The instructions ask for the SQL query alone, without any other text or a code block.